During a trial rollout, a repository administrator named Oskar notices that his new pull request check adds no labels and requests no reviewers, although he granted both. Its findings also show up inside Claude's explanatory comment, where he expected review threads. This is how observe mode works in Claude Approvals, which is in public beta for Team and Enterprise plans.

In observe mode, a classifier run keeps only `findings` and `code` from the `tools` list in its `def.yml`, so `comment`, `labels`, and `reviewers` are dropped. Approvals can list new findings in the comment that explains its verdict, in place of new review threads. The limits apply while the policy file says `mode: observe`, or while every rule that names the classifier and matches a changed file says so.